As SSRF protection, the MCP tunnel proxy by default accepts only upstream servers at RFC1918 private addresses (`10/8`, `172.16/12`, `192.168/16`). One way to satisfy it is to run the MCP server as a Compose service on the proxy's network. The alternative is a narrow, deliberate `upstream.allowed_ips` setting, with `0.0.0.0/0` avoided outside local testing. An upstream that resolves to `127.0.0.1` or to a public IP otherwise triggers `IP validation failed: <ip> is not a private address` from mcp-proxy.